Two minutes or fifteen: that is the choice a student gets when setting up Anthropic's law-student plugin. With 2 minutes, the plugin learns whether the student is a 1L, 2L, 3L or in bar prep, which classes they are taking, and their bar exam date if they have one. Spending 15 minutes also captures flashcard subjects, weak areas, a drill-me or explain-to-me learning style default, past outlines, graded essays and old exams, and professor exam history from uploads. The "Quick or full?" question comes from the `cold-start-interview` skill in the claude-for-legal repository.